`CLAUDE.md` files outside the working directory itself load at different times in the Claude Agent SDK, depending on their position relative to `cwd`. Those in directories above `cwd` are loaded at session start. Those in subdirectories of `cwd` are loaded on demand. Both kinds require the `"project"` setting source, meaning that `settingSources` (`setting_sources` in Python) includes `"project"`. With `cwd` set to `repo/app`, for example, `repo/CLAUDE.md` is in context from the start, while `repo/app/api/CLAUDE.md` loads on demand.